A graduate student writing about response times in language model agents needs to state the sample size of a published experiment and whether caching was involved. Tendai is citing the broad comparison of settings in the Claude Cookbooks latency optimization results, which is stored in `sweep.jsonl` under `latency_optimization/results` in the anthropics/claude-cookbooks repository.

The figures he needs are these. The run made 15,246 task attempts, of which 15,172 count. They span 3 rounds and 33 settings. Prompt caching was on for every line, and each line says so: its `caching` field reads "on". The file is about 8.4 MB.

Tendai should quote 15,172 as the number of counted attempts and 15,246 as the number run, and describe the timings as those of cached requests, since no line in this file ran without caching.